Claude Platform on AWS supports vision, Claude's image-input feature, with stable status and no platform-specific note attached. That sets it apart from the two other AWS offerings. Amazon Bedrock and Amazon Bedrock (bedrock-runtime) are stable as well, but they come with three conditions:

- Image sources must be base64.
- Each image is capped at 5 MB (base64-encoded).
- The total request size is lower.